A tracking entry in the `## Sourcing events` block of the Claude for Manufacturing supplier-quote-request skill has a `###` heading, one line giving Trigger, Breaks, Due and Status, and then a table with a row per supplier. The table has seven columns: Supplier, Approval, Drafted, Sent (per buyer), Due, Response and Chased. The skill's example begins like this:

```
### SRC-2026-10-14-PN-4471-B-BO — black oxide, PN-4471-B Rev 2 (Fairview)
Trigger: quote EH-RFQ-0912 line 1 | Breaks: 50, 200 each | Due: 2026-10-28 | Status: open
| Supplier | Approval | Drafted | Sent (per buyer) | Due | Response | Chased |
|---|---|---|---|---|---|---|
```